Being signed in already, or having linked the AWS account to the organization earlier, doesn't let an admin skip anything when setting up zero data retention (ZDR) for end customers on Amazon Bedrock. Once the Anthropic Verification Portal opens, an admin who can accept the terms has 10 minutes in that browser to sign in again to the chosen organization and link the account, picking **Customer use** if prompted. Only the final action can be dropped: a company that has previously accepted the **Platform Zero Data Retention terms** is done after linking. Otherwise the admin accepts them now.